Markifact's Display & Video 360 MCP is the component described in the Claude marketplace listing for the plugin Display & Video 360 by Markifact. According to that listing, it builds three kinds of object in Display & Video 360 (DV360): campaigns, insertion orders and line items. The listing adds a condition that covers this building work, which is that each change waits for the user's approval.